**Do I need to build an environment myself before my first Claude Code cloud session?**

Usually not. If you have no cloud environment yet, Claude Code onboarding sets up one named **Default**. The exception is an organization that has turned off personal environments, in which case onboarding doesn't set it up.

How Default arrives depends on where you onboard. In CLI flows, Claude Code tries to create Default for you, for example after `/web-setup` sends your token. With web onboarding on a Pro, Max, or Ultra plan, you get Default automatically. Web onboarding on Team and Enterprise plans differs by organization: claude.ai/code creates Default in some, and otherwise you may see a **Create your first cloud environment** form that produces the same environment with its default values.